**One program, two workspace ids**

*Can a single C# app talk to two Claude workspaces? Short example please.*

Yes. With the Anthropic C# SDK, build one `AnthropicClient` whose `ClientOptions.ExtraHeaders` carries the first id under `anthropic-workspace-id`. Derive a copy through `WithOptions` with the second id, and call `Messages.Create` on that copy:

```csharp
using System.Collections.Generic;
using Anthropic;
using Anthropic.Core;
using Anthropic.Models.Messages;

AnthropicClient client = new(new ClientOptions
{
    ExtraHeaders = new Dictionary<string, string> { ["anthropic-workspace-id"] = "wrkspc_..." },
});

var otherWorkspace = client.WithOptions(options => options with
{
    ExtraHeaders = new Dictionary<string, string> { ["anthropic-workspace-id"] = "wrkspc_other" },
});

var message = await otherWorkspace.Messages.Create(new MessageCreateParams
{
    Model = "claude-opus-5-6",
    MaxTokens = 1024,
    Messages = [new UserMessageParam { Content = "Hello" }],
});
```

Calls on `otherWorkspace` send `wrkspc_other`. Calls on `client` continue to send the first id, because `WithOptions` leaves the original client unchanged.